A sales manager wants to set Claude up for her pipeline work. She expects to hunt down several task procedures, a link to an outside service, and a few shortcuts separately, and would rather add everything at once.

That bundle is a plugin. In the Claude apps, plugins are packages that contain several skills together with connectors, commands, and agents, so that you add them as one unit. A skill is a single task-specific procedure that Claude loads when a request matches, and MCP connectors let Claude reach external services and data.

The bundling also governs how she manages the parts. Skills inside a plugin turn on and off with the plugin, and she handles them from the plugin's page at claude.ai/customize/plugins/yours. A skill that's part of an installed plugin can't be removed from her skills list.